Choosing the model ID turn by turn, for instance a cheaper model for easy questions, spreads one Claude API conversation over several models. A fallback that takes over when the primary model is unavailable has the same effect, as does any router in front of the API. Under preserved thinking, every replayed `thinking` block records its producing model, and a model that cannot read that producer's blocks runs without them. Per-turn model selection, fallbacks and routers are therefore the typical origin of the result called `model_binding_mismatch`.